**Executive Summary: What We Would Be Applying For**

*Situation.* Our teams use Claude inside a customer support tool bought from a software vendor. That vendor has asked us to apply to Anthropic for zero data retention or Enterprise Frontier Safeguards (EFS). Because the request came from the vendor, we apply from the link it gives us. A company with no such request follows "Apply for Enterprise Frontier Safeguards" instead. The link leads to the Verification Portal, Anthropic's site for program applications, where the vendor is labelled a "platform" or "partner".

*What approval can give us.* There are two possible benefits for requests sent through the vendor, and both hinge on the vendor:

1. EFS, provided the vendor supports it.
2. A data retention exemption, under which models that require data retention run under the vendor's Legacy zero data retention (Legacy ZDR). The vendor must have Legacy ZDR and must have completed its own steps with Anthropic. Requests under Anthropic's Cyber Verification Program fall outside the exemption.

*What we would confirm.* Approval through a vendor extends to our internal use and nothing more, and the application asks us to confirm this. EFS carries a matching limit: it is for internal use unless Anthropic approves us to offer EFS to our customers.

*Contract position.* EFS is in beta. It is made available under our agreement with Anthropic, such as the Internal use only terms, the Commercial Terms of Service and the Service Specific Terms.

*Questions to put to the vendor before applying.* Does it support EFS? Does it have Legacy ZDR? Has it finished its own steps with Anthropic?